An engineering manager at a travel-booking startup depends on an SDK for the Model Context Protocol (MCP). When a feature is retired, her team can't move until the SDK supports the new approach, and she fears that wait will consume the whole notice period.

SEP-2596, the MCP feature deprecation policy created 2026-04-17, sized its window with that sequence in mind. The twelve-month minimum spans at least two of the six-month release cycles discussed at the NYC maintainer meeting of March 31, 2026. One cycle is for SDK maintainers to ship migration support, and one is for downstream adoption by teams like hers.

She can sketch a plan in two halves, counting from the release of the specification revision in which the deprecation takes effect: SDK support first, her own migration second. Twelve months is the minimum, and Core Maintainers may keep a feature Deprecated longer.